**Older uploads all show `null` for sensitivity labels. Is the API broken?**

Probably not. When Claude's Compliance API omits `purview_sensitivity_labels` or sets it to `null`, Anthropic recorded no answer about that file's Microsoft Purview labels. An upload from before labels were on is one cause. Others include an organization that doesn't get labels and some ways of adding a file.

Check whether these are project files, too. File metadata and chat messages always leave the field absent or `null` for project files.

A missing field doesn't show that the file is unlabeled. The file can still have a label, and the Activity Feed might show it, so look at the upload activities there. Labels are in beta for Claude Enterprise organizations.